Shopping agents on Claude are AI agents that retailers run to help their customers find and buy products. Anthropic reports two results for them: retailers running these agents have seen carts up to 35% larger, and they have seen shoppers 60% more likely to complete a purchase. Both figures are Anthropic's own claim, and the 35% figure for cart size is an upper bound.